An agritech firm writes season-long crop plans with Claude and is choosing where to host the service. One requirement is fixed: a plan that pauses has to be continued.

Resumable Messages covers that requirement by resuming a paused turn. It is available in beta on these platforms:

- Claude API
- Claude Platform on AWS
- Claude Models on Google Cloud (Anthropic managed)
- Claude Models on Google Cloud (Google managed)
- Microsoft Foundry
- Amazon Bedrock
- Amazon Bedrock (bedrock-runtime)

The two Bedrock options carry restrictions. Neither offers Resumable Messages in AWS GovCloud. On Amazon Bedrock (bedrock-runtime), the feature works through InvokeModel only, so a prototype built on Converse has to switch to InvokeModel before it can resume turns.